**skill-development skill (plugin-dev toolkit)**

The skill-development skill in Anthropic's plugin-dev toolkit is for creating new skills for plugins or improving the quality of existing skills. It is based on the skill-creator methodology, adapted for Claude Code plugins. Its trigger phrases include "create a skill", "add a skill to plugin", "write a new skill", "improve skill description" and "organize skill content". As examples, it offers plugin-dev's own skills to study as templates.